**Worked example: handling a failed join in the Zoom Video SDK for Web**

A developer has created and initialized a client and now needs to join a session. In the strict lifecycle set out by the architecture guide in the video-sdk skill of the partner-built Zoom plugin (Anthropic's knowledge-work-plugins repository), the order is Create client → Init → Join → Get Stream, followed by using features and listening to events. Join is the third step, and it is the call that the guide uses to show its error handling pattern.

The pattern places the awaited `client.join()` call in a try block and branches on `error.type` in the catch block:

```javascript
try {
  await client.join(topic, signature, userName, password);
} catch (error) {
  switch (error.type) {
    case 'INVALID_PARAMETERS':
      console.error('Invalid join parameters:', error.reason);
      break;
    case 'INVALID_OPERATION':
      console.error('Duplicate operation:', error.reason);
      break;
    case 'INTERNAL_ERROR':
      console.error('Service unavailable:', error.reason);
      break;
    default:
      console.error('Join failed:', error);
  }
}
```

Suppose the caught error has the type `INVALID_PARAMETERS`. The first branch runs and prints `Invalid join parameters:` followed by `error.reason`. The parameters of the call are `topic`, `signature`, `userName` and `password`.

If the type is `INVALID_OPERATION` instead, the code reports a duplicate operation. A type of `INTERNAL_ERROR` is reported as the service being unavailable. In all three of these known cases, the value logged is `error.reason`.

An error with any other type falls to the default branch. That branch prints `Join failed:` and logs the whole `error` object rather than its `reason` property alone.